**What do I authenticate with for Claude on Google Cloud, and which roles do I grant?**

Use Google Cloud credentials, which both Claude offerings on Google Cloud accept, including Application Default Credentials. The roles depend on the offering, because access to each is granted separately through its own IAM roles. Claude Models on Google Cloud (Anthropic managed) has three:

- `roles/claude.admin`
- `roles/claude.user`
- `roles/claude.viewer`

Claude Models on Google Cloud (Google managed) relies on Agent Platform IAM roles instead. If one developer or service needs both offerings, plan two grants: a `roles/claude.*` role for the Anthropic managed offering and an Agent Platform role for the Google managed one.